**Q: Is there anything outside the request body that can make a call to Claude Opus 5.6 get rejected?**

A: Yes, data retention. Claude Opus 5.6 requires 30-day data retention, and the exception is an organization that is eligible to use this model with zero data retention. On the Claude API, a request to `claude-opus-5-6` that doesn't satisfy the requirement comes back as a 400 error.

Two groups should read the model-specific data retention requirements before sending traffic: organizations that use zero data retention, and developers who reach Claude Opus 5.6 through a cloud platform. The exception depends on eligibility for this particular model, so confirm it first if you fall in the zero-data-retention group.